An integration built on Claude Managed Agents, a beta feature, should not look like one of Anthropic's own products, and that rule extends to what the integration is called. Adding the word "Agent" to an Anthropic product name does not make it acceptable. The branding guidelines rule out "Claude Code" along with "Claude Code Agent", and "Claude Cowork" along with "Claude Cowork Agent".